`.claude/skills/<name>/SKILL.md` is the form a skill must take for the Claude Agent SDK: a file on disk, inside a folder for that skill. Skills are markdown files that carry specialized knowledge or invocable workflows, and they have to be created as filesystem artifacts. The SDK offers no programmatic API for registering one, so a skill cannot be defined in Python or TypeScript code and handed to `query()`.